**Q: No Office agent on my machine. How does the tabular-review skill in claude-for-legal get me a spreadsheet?**

When Claude in Excel / the Office agent isn't available, the Excel Output Spec for the corporate-legal plugin's tabular-review skill tells Claude to use openpyxl. Claude is to check whether it is installed with:

```
python3 -c "import openpyxl"
```

If the check shows that openpyxl is missing, the spec leaves two routes. Claude can offer to install it:

```
pip3 install openpyxl
```

Or it can fall back to CSV output. Installation is framed as an offer to you. Where the Office agent is available, building directly in Excel remains the spec's preferred path.